Yuki builds internal plugins that her company distributes to staff through Claude Desktop. She would like to learn about a bad name at her own desk, before a sync turns the plugin away.

Claude Code's validation command covers this:

```
claude plugin validate
```

Claude Code 2.1.221 (August 4, 2026) added warnings to `claude plugin validate` that appear when a name would be rejected by Claude Desktop's managed marketplace sync. The check applies to marketplace names as well as plugin names.

Yuki runs the command before publishing. If a warning points at her plugin's name or at the name of the marketplace holding it, she renames it and validates again. She needs version 2.1.221 or later for these warnings, which `claude --version` confirms.